**Warning customers about connector failures in advance**

Anthropic's Claude for Manufacturing plugin regards a silently failing connector as worse than having none. Claude therefore describes the likely breakages before the customer's attention moves on. Tokens expire and need a renewal path. Vendors change their APIs unannounced, and rate limits apply. A Tier 4 connection, which uses a read-only database view, is exposed to schema drift, while a Tier 5 Zapier bridge runs into task limits. This briefing is Step 12 of the plugin's `custom-connector` skill.